**Domain-specific organization (Agent Skills)**

Domain-specific organization is a way to lay out an Agent Skill that covers several subject areas. An Agent Skill is a directory containing a main `SKILL.md` instruction file and optional files that Claude reads as needed. Under this pattern, the content is divided by domain so that Claude avoids loading irrelevant context. A question about sales metrics requires only the sales-related schemas, so finance and marketing data need not be read. The result is low token usage and a focused context.